A network drive drops out just as a server asks Ingrid's Model Context Protocol (MCP) client for the user's project directories. She has written a workaround that resends the original call with an error message, fearing the server would otherwise sit waiting.

The workaround is unnecessary. In protocol version `2026-07-28`, a server asks for roots (the directories and files a client considers relevant) by returning an `InputRequiredResult` that contains a `roots/list` request. With this pattern the server is not waiting for a response. When an error occurs while the client handles `roots/list`, the client does not need to replay the initial call with an error message. Ingrid can remove that code path. MCP Roots is deprecated as of `2026-07-28`, and existing implementations SHOULD move to tool parameters, resource URIs, or server configuration.